A streamed thinking summary puts the readable summary of Claude's reasoning into a streaming Claude API response, so an app can display it and then the answer. Timing depends on the model: with Claude Opus 5.6 and Claude Sonnet 5.6, the summary comes only once the reasoning has ended. An app that needs something on screen during the reasoning itself should use thinking titles, which supply a short status line while Claude thinks.